**Design note: conversation storage for a chat service that uses Claude thinking**

This note covers a multi-turn chat service built on the Claude Messages API. Thinking is the reasoning Claude performs ahead of its answer, and it shapes what the service stores and resends.

**Store full responses.** Besides text, a response can carry two other block kinds: thinking blocks and redacted thinking blocks. They have summaries and signatures associated with them, they can arrive in a stream, and they can be included in later requests. The service saves each response's content whole and returns the blocks unchanged on the next turn.

**Treat history as append-only where possible.** Whether Claude can use a returned block is settled by preserved thinking, the set of checks applied to thinking blocks from previous turns. Edits to the system prompt, tools, or earlier messages can make later blocks invalid, so the service avoids casual rewrites.

**Budget the context window per model.** Thinking counts against the context window, and Claude models differ in which earlier thinking blocks they keep. The service therefore tracks context use for each model instead of assuming one rule. Thinking block clearing can free space that earlier blocks occupy.

**Keep thinking settings beside the model ID.** Each Claude model has its own default thinking behavior and its own accepted values for the `thinking` field, and what a value does also varies by model. Configuration pairs every model ID with a `thinking` setting checked for it, so that a model swap prompts a review of both.